A Java class that streams a Claude response and rebuilds the full message draws on three packages of the Claude Java SDK. The stream handle comes from the HTTP core package as `com.anthropic.core.http.StreamResponse`. The builder of the final message comes from the helpers package as `com.anthropic.helpers.MessageAccumulator`. The event and result types come from the messages model package as `RawMessageStreamEvent` and `Message`.

```java
import com.anthropic.core.http.StreamResponse;                 // stream handle
import com.anthropic.helpers.MessageAccumulator;               // builds the message
import com.anthropic.models.messages.Message;                  // final result
import com.anthropic.models.messages.RawMessageStreamEvent;    // each event
```